**Q: I assume Minutes Conversation Memory only works with Claude and keeps notes in its own proprietary format. Correct?**

A: Neither assumption holds. Minutes Conversation Memory, a plugin in the Claude marketplace, writes structured plain markdown into `~/meetings/` on your machine. Its policy-aware local tools expose those files to Claude Desktop and Claude Code, and also to Codex, Gemini CLI, Cursor, OpenCode, Pi and MCP-compatible clients, meaning applications that support the Model Context Protocol. The plugin's listing states that this involves no proprietary SDK and no API key. The tools apply policy when they expose your files: restricted meetings, for example, are left out of agent results by default.